Dana's long/short fund has plenty of stocks to own but few to bet against, and she wants a list of warning signs to filter on. The short screen in the idea-generation skill, found in Anthropic's anthropics/financial-services repository, looks for seven:

- Declining revenue or decelerating growth
- Margin compression
- Receivables or inventory rising relative to sales
- Insider selling
- A valuation premium to peers without justification
- High short interest (shares already sold short) with deteriorating fundamentals
- Accounting red flags, such as auditor changes or restatements

High short interest is listed together with deteriorating fundamentals, not as a sign by itself. The skill also warns that short ideas need higher conviction, because timing is harder and the risk is asymmetric, so Dana should treat the results as candidates only.